A freelance web developer copied a Claude Code automation script from a teammate. Its JSON response includes a flag that sounds like it hides the script's output. He flips it between true and false and notices no difference, so he suspects a typo.

The script is a hook, a command that Claude Code runs at a lifecycle event, and the flag is this one:

```json
{ "suppressOutput": true }
```

There is no typo. `suppressOutput` is one of the universal fields of hook JSON output, alongside `continue`, `stopReason`, `systemMessage` and `terminalSequence`. Every event accepts it and it defaults to `false`, but it has no effect. Setting it to `true` hides nothing, so he can delete it from the response. If the goal is fewer warnings on screen, he can leave out `systemMessage`, the field that shows a warning to the user.